Priya, a backend engineer at a logistics startup, wants to set up a new configured workspace for her team's sessions on the Claude platform. First she wants to see which ones her colleagues have already made, so she doesn't build a duplicate.

Both tasks use the same path in the beta Environments API of the Claude platform, and the HTTP method decides which one happens:

```
GET  /v1/environments
POST /v1/environments
```

The `GET` request is List Environments. It supports pagination, so Priya can work through a long list one page at a time. Once she is sure nothing suitable exists, she sends the `POST` request, Create Environment, which creates a new environment with the configuration she specifies.